The `ai-tool-handoff` skill in Anthropic's corporate-legal plugin (`claude-for-legal` repository) sends a diligence category to a bulk-review tool such as Luminance or Kira only when three conditions all hold. First, the category has more than 50 documents; below that, the skill says it is faster to just read them. Second, the extraction target is a clause type the tool is good at: change of control, assignment, exclusivity, MFN (most favored nation), termination or auto-renewal. Third, the documents are reasonably uniform, such as customer contracts on similar paper, and not a mix of contracts, letters and board minutes.